**My Claude Tag report needs a row for every Slack channel, but about forty of them aren't returned by the API. What do I put in those rows?**

Use the settings of the workspace that each channel belongs to. The lists in the Claude Tag API, a beta limited to Claude Enterprise organizations, hold only channels that are set up. A channel that isn't set up stores no settings of its own and follows its workspace.

Call List Slack Workspaces with `include_inherited` set to `true` (`includeInherited` in Java and PHP, `IncludeInherited` in C# and Go), and copy the matching workspace's values into those rows. On an Enterprise Grid, also list the channels stored under the Grid's ID first. A channel shared across Grid workspaces is an exception, since Claude might use only your organization-wide Slack defaults there.